**Q: Can Claude Approvals reserve the serious findings for our leads and let anyone with write access close the rest?**

Yes. Findings are review threads reported by a classifier, and `findings.resolution` can be a list of `{ if, from }` sets whose `if` condition can read `finding/severity`:

```yaml
# in .claude/approvals.yml, on a rule with no if, beside verdict
    findings:
      resolution:
        - { if: "finding/severity >= high", from: acme/leads }
        - { from: humans }
```

When your conditions read only `finding/severity`, the first set whose condition is true decides. End the list with a set that omits the `if` key, as the second one does. `humans` includes authors, and listed users can pass a failed review by closing findings with nothing fixed, so consider a shorter list there.